A UI designer on an Unreal project has finished the panel of buttons that participants will press during a Zoom call and asks the programmer when the panel can go live. The programmer checks the Unreal join/start pattern in the Meeting SDK skill of the partner-built Zoom plugin for Claude (anthropics/knowledge-work-plugins). Its fourth step reads: "Bind wrapper event callbacks before user-interactive meeting controls."

Event callbacks are the handlers attached to events from the SDK's wrapper, and the pattern puts their binding ahead of any control a user can interact with. So the panel waits. In the listed order, the wrapper SDK context is initialized, the app authenticates with a backend-provided short-lived token or signature, join/start is triggered through the wrapper API, and the callbacks are bound before the designer's buttons become interactive.